To click at `[640, 60]` on behalf of the Claude API's computer use toolset (`computer_toolset_20260801`), an application performs the click itself, in a container or virtual machine that it controls. The position is read from the `input` of this block:

```json
{
  "type": "tool_use",
  "id": "toolu_01HqCF3nJ4Vzr8sTkPZ2wxYA",
  "name": "left_click",
  "toolset_name": "computer",
  "input": { "coordinate": [640, 60] }
}
```

Deciding that the block means a desktop click takes two fields read together: the member tool (single action) in `name` and the toolset in `toolset_name`.